# Lab exercise: from eligibility list to approved profile (EFS, Anthropic Python SDK)

**Goal.** Your company serves Claude to end customers through Amazon Bedrock. Prepare a new one, Example Co, for Enterprise Frontier Safeguards (EFS) by producing an approved user profile, which identifies Example Co to Anthropic.

**Task 1. Find the newest eligibility list.** The check is identical to the one on Claude Platform. Print the list's ID, file size and SHA-256 hash.

```python
import anthropic

client = anthropic.Anthropic()

page = client.beta.user_profiles.eligibility_lists.list(
    policy="efs_edc_20261119",
    limit=1,
)

for version in page.data:
    print(version.id, version.file.size_bytes, version.file.sha256)
```

Expected result: an ID that begins with `elst_`.

**Task 2. Search for the customer.** Download the list to your own systems and look for Example Co. A script for this is available from your Anthropic account team. If the name is absent, ask that team.

**Task 3. Create the profile and attest.** The attestation says that Example Co is on the list, so substitute the ID printed in task 1. The call uses a beta.

```python
profile = client.beta.user_profiles.create(
    name="Example Co",
    policy_attestations={
        "efs_edc_20261119": {
            "type": "list",
            "eligibility_list_id": "elst_011CZkZEw1jJdr7oATSiWoB2",
        },
    },
    betas=["platform-efs-attestation-2026-11-05"],
)

print(profile.id)
```

Expected result: an ID that begins with `uprof_`. Store it.

**Task 4. Wait for Anthropic.** A created profile isn't yet an approved one. Call `client.user_profiles.retrieve(profile_id)` with the stored ID and read `programs.efs.status`. Onboarding continues when the value is `active`. Teams using C# or Go read `Programs.Efs.Status`.